**My Claude Agent SDK session keeps growing. Can I shrink the history without losing the thread of the conversation?**

Yes, send the built-in `/compact` command. In the Claude Agent SDK, a command is anything you run by starting your prompt string with `/<name>`, and `/compact` is the one that makes your conversation history smaller. It summarizes the older messages and preserves the important context, so the work can carry on from a shorter history.

One condition applies: compaction needs an existing conversation, and that conversation has to contain enough prior messages to summarize. Have the conversation first, then send `/compact` into that same conversation. When compaction runs, the SDK yields a system message with subtype `compact_boundary` that reports the result.